Before a clock-in or clock-out time (a punch) is written for an employee, the owner must have supplied that time and must have looked at the entry. A time that Claude inferred or assumed does not qualify. These two conditions govern every use of the `record_time` tool by Claude when it prepares payroll, and they come from payroll-prep, the skill in Anthropic's small-business plugin that checks timesheets and stages a run for the owner's approval.